A Terraform provider runs with access to the Anthropic credentials of the person using it, and a provider fetched from an unofficial address could read those credentials. For that reason, Anthropic names exactly one official source address for the Anthropic Terraform provider. A configuration should point to it with `source = "anthropics/anthropic"`, since no other address is official.